`by_wallet` and `by_asset` are the two cost basis modes recognized by the `tres-erp-rule-suggestions` skill in the TRES Finance plugin for Claude Code. With `by_wallet`, also indicated by `cost_basis_by_internal_account: True`, inventory is tracked per wallet and the wallet is the primary condition for inventory rules. With `by_asset`, inventory is tracked per asset across the entire organization, the primary condition is asset_class, and inventory rules take no wallet conditions.